**Why did Claude for Manufacturing show our Infor M3 run times but leave them uncosted? Is it waiting for us to tell it the time unit?**

If the unit has not been recorded yet, yes, that is the behavior the plugin specifies. Infor M3 sets the time unit for operation times per work center, so the plugin's ERP connector file says the unit is asked at onboarding and never assumed. The answer is recorded in the `### ERP scope` part of the plant profile. Until it is recorded, the skills report operation times as read from M3, mark the unit as unconfirmed, and do not cost those times.